**Q: Sorry if this is basic, but why do the helpers in the subagent demo just sleep? Where's the real work?**

There isn't any, by design. The async subagents demo in the Claude Cookbook's async multi-agent orchestration recipe (Anthropic Python SDK with `asyncio`) shows only the spawn, status, collect and kill mechanics. A trivial `sleep` tool stands in for domain logic, and you drop in your own tools. It is client-side, meaning your Python code executes it:

```python
SLEEP = {
    "name": "sleep",
    "description": "Sleep for the given number of seconds, then return.",
    "input_schema": {
        "type": "object",
        "properties": {"seconds": {"type": "integer", "minimum": 0, "maximum": 10}},
        "required": ["seconds"],
    },
}

async def dispatch_sleep(block) -> str:
    s = int(block.input["seconds"])
    await asyncio.sleep(s)
    return f"slept {s}s"
```

The required integer `seconds` ranges from 0 to 10, and the handler returns a string such as "slept 2s".